`reply_mode` is a Claude Tag channel's reply mode, and it keeps its stored value when you leave it out of the `anthropic_beta_claude_tag_slack_channel` Terraform resource. That sets it apart from `enabled`, `instructions`, `model`, `environment_id`, and `guest_policy`, each of which Terraform clears when omitted. The rule holds for the Anthropic Terraform provider working with the Claude Tag API, which is in beta and available only to Claude Enterprise organizations.